curl does not perform the Workload Identity Federation (WIF) token exchange for you, as the Anthropic SDK and the `ant` CLI do. A workload that calls the WIF endpoints of the Claude Admin API with curl exchanges its JWT, the identity token, for a short-lived `org:admin` bearer token itself. The exchange is the same one any other federated workload uses. The workload then sends the resulting token in the `authorization: Bearer` header.